# Questions and answers: sharing hook variables between Bash and PowerShell in Claude Code

**How does a hook save everything a setup tool changes?**
A `SessionStart` hook can diff its exported variables and append the new lines to the file named by `CLAUDE_ENV_FILE`, which holds variables for later shell commands:

```bash
ENV_BEFORE=$(export -p | sort)
source ~/.nvm/nvm.sh
nvm use 20
if [ -n "$CLAUDE_ENV_FILE" ]; then
  ENV_AFTER=$(export -p | sort)
  comm -13 <(echo "$ENV_BEFORE") <(echo "$ENV_AFTER") >> "$CLAUDE_ENV_FILE"
fi
```

**Will PowerShell commands receive the result?**
From Claude Code v2.1.296 onward they can. Claude Code copies the assignments into their environment, and PowerShell itself never runs the file. Every line must be blank, a `#` comment, or a plain assignment. That test spans all hooks in the session and any script `CLAUDE_ENV_FILE` was set to before launch.

**What counts as plain?**
One assignment at the line's start, in the form `NAME=value`, `export NAME=value`, or `declare -x NAME=value`, whose value Bash would take literally. It may combine single-quoted text, double-quoted text where `$`, backtick, and `"` carry a backslash, and unquoted text limited to letters, digits, and `_ @ % + = : , . / -`.

**What happens when one line fails?**
PowerShell commands lose all the variables and Bash commands keep them. `claude --debug` records `Session environment is not all plain assignments`. Failing examples include `export PATH="$PATH:./node_modules/.bin"`, a `source` command, and the `$'...'` output of `direnv export bash`.

**Are there exceptions with a valid file?**
Sandboxed PowerShell commands get nothing. On Windows, a variable whose value includes `/` or `\` is skipped, as Git Bash and Windows write paths differently.